If a user's description of a device or drug is unclear, the clinical-trial-protocol skill in Anthropic's anthropics/healthcare repository on GitHub allows optional discovery questions at Step 2.6 of initialization. The answers may fill `phase` (for drugs), `setting` (such as hospital, home or ambulatory), `mechanism`, `comparator` (such as placebo, standard of care or active control) and `additional_details`, but a field is written only if it was really clarified that way. They are grouped in `intervention_metadata.json` under `discovery_clarifications`, which may be dropped or left as an empty object `{}` if nothing was asked.